**Why some memory store responses include the text and others don't**

Retrieving an item from a Claude API memory store (beta) returns its text by default, whereas listing, creating and updating do not. The difference comes from the default mode of each operation: `full` for retrieval, `basic` for the other three. The mode determines whether a returned `memory` or `memory_version` carries its `content`. Choosing `full` for a list caps each page at 20 items. The mode is set with the `view` query parameter, for example `?view=full`.